**When single-cell-rna-qc recommends qc_analysis.py**

The single-cell-rna-qc skill, from the Bio-Research plugin in Anthropic's anthropics/knowledge-work-plugins repository, recommends its complete pipeline script `qc_analysis.py` in four situations. One is a standard quality control workflow with adjustable thresholds in which all cells are filtered the same way. The others are batch processing of multiple datasets, quick exploratory analysis, and a user who wants the "just works" solution.